With a grant report due in mid-December 2026, an epidemiologist wanted to know how many more days she could rely on the separate science app installed on her desktop. Her collaborator, who worked under an Enterprise plan, had the same question.

Anthropic's December 2, 2026 changelog entry gave two dates for the standalone Claude Science app. Existing users could keep using it where it was installed until December 16, 2026, or until January 8, 2027 on Enterprise plans. Unless she was also on Enterprise, her cutoff was December 16, while her collaborator had until January 8. After those dates, the entry said, users can use Claude Science (beta) once it is available to them in Claude, where it is accessed on the web or in the desktop app by adding the Claude Science plugin.